Client Authorization is the Zoom OAuth flow meant for chatbot message operations only, as described by the zoom-oauth skill in the partner-built Zoom plugin for Claude. The app requests a token with the `client_credentials` grant, authenticating with its Base64-encoded Client ID and Client Secret:

```bash
POST https://zoom.us/oauth/token?grant_type=client_credentials

Headers:
Authorization: Basic {Base64(ClientID:ClientSecret)}
```

Zoom answers with a bearer token whose scope is `imchat:bot`, whose `expires_in` is 3600, and whose `api_url` is `https://api.zoom.us`.